**Q: Someone at Notion called the product a "translation layer" for AI. Who, and meaning what?**

That was Eric Liu, Product Manager at Notion, quoted in Anthropic's customer story about Notion's work with Claude Managed Agents. His words were: "Approval flows, suggested edits, all those things that humans already understand." He followed that with: "We are the translation layer to agents." Liu was pointing to mechanisms that people already know from working with each other, such as approval flows and suggested edits, as the way to work with AI agents. The remark matches Notion's stated aim of a workspace where the tools that organize human collaboration also serve as the interface to agents.